**Website icons in Claude Desktop on 3P**

Website icons appear in Claude Desktop on third-party (3P), version 20.10192.0 or later, for each site that Claude finds in a web search or cites. To get an icon, the app asks Google using only the site's main domain, such as `example.com`. The address of the page is not sent, and a name without a public domain, such as an intranet host, triggers no request. In a HIPAA-ready organization that uses the Enterprise Admin Console, the app makes none of these requests. Any other organization that handles protected health information stops them by setting `disableNonessentialServices` to `true`.